**Subclassing `Transport` in the Python Agent SDK. Which methods do I have to implement?**

`Transport`, the Claude Agent SDK's abstract base class for reaching the Claude process over a custom channel, has six abstract methods. Four are declared `async def`, while `read_messages()` and `is_ready()` are declared with plain `def`:

```python
async def connect(self) -> None: ...
async def write(self, data: str) -> None: ...
def read_messages(self) -> AsyncIterator[dict[str, Any]]: ...
async def close(self) -> None: ...
def is_ready(self) -> bool: ...
async def end_input(self) -> None: ...
```

`connect()` prepares for communication, and `write(data)` sends raw data consisting of JSON plus a newline. `read_messages()` is an async iterator yielding parsed JSON messages. `close()` ends the connection and cleans up resources. `is_ready()` returns `True` when sending and receiving are possible. `end_input()` closes the input stream, such as stdin for subprocess transports. This is a low-level internal API that may change, and implementations must then be updated.